**Claude Dashboards: data connections**

Claude Dashboards, announced in beta by Anthropic on October 8, 2026, connects to a company's data platform, such as Amazon Redshift, BigQuery, ClickHouse, Databricks, or Snowflake. The user asks a question in plain language. Claude then pulls answers from the data, builds the dashboard, and keeps it current as the data changes. The product also works with a user's other connectors; one example Anthropic gives is a dashboard of Salesforce opportunities.